Anthropic's method for measuring a Claude workload opens with two steps. First, pull a few tasks from production logs, weighted like real traffic, and write an outcome check for each, such as tests pass, ticket closed, or row count correct. Record cost per task next to the score. Second, baseline the model tiers across effort levels, not just the default, and plot score against spend. Any multimodel configuration must beat the single model's whole curve.